Two engineers at a solar-panel quoting company disagree about where to host a new estimator built on Claude Mythos 5.2. One prefers AWS and the other Google Cloud, and both want to control where the model does its processing.

Data residency support settles part of the argument. The feature sets where model inference runs through `inference_geo`, with the values `"us"` and `"global"`. Claude Mythos 5.2, Mythos 5.1 and Mythos 5 support it on the first-party Claude API and on Claude Models on Google Cloud (Anthropic managed). None of the three is listed for Claude Platform on AWS.

Keeping Claude Mythos 5.2 therefore means the Claude API, with the Messages API or Managed Agents, or Google Cloud (Anthropic managed), with the Messages API alone. Choosing AWS means picking a model listed there, such as Claude Fable 5.2 or Claude Opus 5.6.